# Memo to finance: why the coding agent keeps its 64,000-token output cap

**Request.** Finance asked whether cutting `max_tokens`, the Claude API parameter that caps one response's length, to 16,384 would reduce the coding agent's bill.

**Answer.** Engineering recommends against it. The model cannot see the cap, so it does not write more economically under a lower one. A turn that needed more room is thrown away and still charged. Retries rarely recover the loss: most capped attempts fail again at the same cap, and a retry at a higher cap comes on top of the wasted attempt.

**Evidence.** Anthropic measured this on an internal repository-task benchmark, with one attempt per task, default effort on the Messages API, and list prices. The models ran separately, so compare caps within a model.

| Model | `max_tokens` | Cut off | Solved | Per solved task |
| --- | --- | --- | --- | --- |
| Claude Opus 5.5 | 16,384 | 25% | 57.6% | $5.38 USD |
| Claude Opus 5.5 | 64,000 | 0% | 75.6% | $5.38 USD |
| Claude Fable 5.2 | 16,384 | 85% | 20.3% | $27.96 USD |
| Claude Fable 5.2 | 64,000 | 2% | 77.4% | $24.42 USD |

The 16,384 rows average two runs; the others are single runs. On Claude Opus 5.5 the low cap left the cost per solved task unchanged while solving fewer tasks. On Claude Fable 5.2 it made each solved task more expensive.

**Plan.** We keep 64,000, the recommended value for agentic work, and use the maximum of 128,000 where one cut-off attempt is costly. Responses that large are streamed, and `stop_reason: max_tokens` counts as a failure. Savings will come from the effort setting, which governs thinking, tool calling and self-verification and which the model can see.